**Q: We just switched on an automated monitoring loop with Claude. What early number tells me it's helping?**

Measure the time from a control-band breach to an `intent.md` landing in the triage queue. This is the leading indicator for Stage 6 (Maintain) in the AI-native SDLC playbook. A control band is a range around a metric's normal level, and `intent.md` is the document in which Claude writes its diagnosis in the Stage 1 (Plan) format.

Compare that duration with your old time from incident to post-mortem action. The start of the clock is already recorded: the log of the detection script, the deterministic script that watches the metric and invokes Claude, has the breach timestamp and the tier of the incident.